The compose-outreach skill of the partner-built Common Room plugin structures a LinkedIn message in three steps. First comes a personal acknowledgment of what the sender noticed about the recipient, then one brief sentence on why the sender reached out, and last a soft invitation to connect or respond. The skill's formats guide gives this example: "Saw your post about [topic] in [community] — our team has been thinking about the same problem. Would love to share what we've learned. Open to a quick chat?"